A bike-rental kiosk backend logs the same failure for every rider who logs in with a Claude account: the authentication library refuses the token. The developer is about to start rewriting the login flow.

One comparison comes first. In Sign in with Claude, which is a Beta Service and can change during the beta, Anthropic signs each ID token with either ES256 or RS256, and the token's header records the algorithm in a field called `alg`. The developer should read that `alg` value from the rejected token and compare it with the algorithm that the library or service expects. An app that was never switched in the Claude Console receives ES256 tokens, so a library expecting RS256 would see a different algorithm from the one it wants. If the values differ, the mismatch is the thing to fix.